**Q: I send my bills through Zoho. Is there a way to hook that up to Claude so I can just ask about invoices in plain language?**

Yes. Zoho Invoice has a listing in the Claude marketplace on claude.com, where it appears as a plugin with an "Add to Claude" link. The plugin is built around the Zoho Invoice MCP Server, also called the Zoho Invoice MCP connector, which is the component that connects an AI assistant to Zoho Invoice. According to the listing, the server lets AI assistants manage invoices, payments and billing data using natural language, so requests about that data can be phrased as ordinary sentences.